The tool input `{"project_id": "MEG-2026-0142"}` can reach an app streaming from the Messages API as three fragments: `{"project_`, then `id": "MEG-2`, then `026-0142"}`. The first break falls inside the key and the second inside the value, since the pieces may be cut at any point. Each fragment is the `partial_json` string of a `delta` whose type is `input_json_delta`, delivered in a `content_block_delta` event such as this one:

```json
{"type": "content_block_delta", "index": 0,
 "delta": {"type": "input_json_delta", "partial_json": "id\": \"MEG-2"}}
```